The `interleaved-thinking-2025-05-14` beta makes extended thinking (type `"enabled"`, deprecated) interleave, meaning Claude thinks between tool calls, on seven models: Claude Opus 4.5, Claude Haiku 4.5, Claude Sonnet 4.5, Claude Opus 4.1, Claude Opus 4, Claude Sonnet 4, and Claude Sonnet 4.6. Two cautions apply on Claude Platform. For Claude Sonnet 4.6 this use is deprecated, and adaptive thinking replaces it. For Claude Opus 4.6 the beta has no effect, since only adaptive thinking interleaves on that model.